**Q: What's the faint text and the little `+2` that show up when I type `/com` in the middle of a prompt? I'm not in fullscreen.**

That is how Claude Code displays mid-prompt command completion outside fullscreen rendering. The faint text, called ghost text, is the remainder of the top matching command's name, drawn at your cursor. A count such as `+2` appears when more commands match the letters you typed.

What `Tab` does depends on how many matches exist. With only one match, `Tab` inserts it. With several, `Tab` opens the list, and you choose a row using the arrow keys and `Enter`. Fullscreen rendering behaves differently, since there the matches open as a list while you type.